**Nightly job failed once and never ran again**

*We use a scheduled deployment in Claude Managed Agents for a nightly report. One run failed around the time its model was retired, and no sessions have started since. Shouldn't it try again the next night?*

That pattern is what a retired model causes. When a scheduled deployment uses a retired model, the next scheduled run fails, and the deployment then stops starting sessions.

To fix it in Claude Managed Agents (beta), update the agent to a supported model and move the deployment to the new agent version. The second step is required even if you already updated the agent, because scheduled deployments keep the old agent version until you move them. For your other deployments, make the move before the retirement date on the Model deprecations page.